**Q: We run Claude Desktop on 3P with a few remote MCP servers pushed out by IT. Can Claude send actual files to them, or pull files back?**

Yes, in Claude Desktop 19.28495.1 or later, for managed `http` servers (connectors deployed through `managedMcpServers`) that support file exchange. Two keys control it, and both are off by default:

- `mcpFileUploadsEnabled` set to `true` lets Claude send files from the session's folders. In a task, it also covers files the user attached.
- `mcpFileDownloadsEnabled` set to `true` lets Claude save files that these servers offer for download.

Neither key works in a HIPAA-ready organization on the Enterprise Admin Console, or in Code sessions on an SSH host. For Code sessions in WSL, both keys need Claude Desktop 20.24353.0 or later.